Function, the lab testing service behind the Function Health listing on the Claude marketplace, includes 160+ lab tests per year, according to that listing. The listing gives three aims for these tests. They are meant to monitor 1,000+ diseases, to help uncover possible causes of unexplained symptoms, and to "create a roadmap for feeling your best." These figures and aims are the listing's own claims about the service.